A legal summary might need to be shorter or longer, lighter or heavier on technical terms, or pitched at a broader or finer level of detail. With Claude Opus 5.6, the model Anthropic recommends starting with for this work, each of those adjustments is made by editing the prompt's details. For example, a developer who finds a sublease summary too wordy can revise the prompt to ask for a less verbose one.